**A restored server that can no longer verify**

After a disk failure, a camping-gear rental shop rebuilds its jobs server from an old backup. Credentials work and API calls succeed, yet the log check exits with status `1`. A signing key was replaced after the backup was taken.

The restored copy of `axt-verify`, Anthropic's tool for verifying the Access Transparency transparency log (beta, Compliance API), is out of date. Each release has its keys built in and never reads a key from the API, so network access cannot teach an old release a new key. A release that does not carry the key in use fails with exit status `1`.

Install and run the release that carries that key, and this failure clears. A checkpoint that fails the signature check is a verification failure to report to your Anthropic account representative or Anthropic support.